A lab operations manager wants three groups to standardize instrument exports with Claude: her company's scientists, an independent consultant with a personal Claude account, and a developer who works in Claude Code. She is unsure whether each needs a different tool.

All three use the same Instrument Data to Allotrope skill, which is distributed as a downloadable ZIP file. In Claude.ai, an Organization Owner on a Team or Enterprise plan uploads the ZIP under the organization's skills and plugins, with the switches for skills and code execution both on. An individual user such as the consultant opens skills in Claude, selects Add, and uploads the ZIP. For Claude Code, the developer unzips it on his own computer so that the skill file sits at `~/.claude/skills/instrument-data-to-allotrope/SKILL.md`. The skill converts raw instrument files into Allotrope Simple Model (ASM) JSON or flattened 2D CSVs.